**Reading the tool list of the Highspot by Seismic plugin**

The Claude marketplace page for Highspot by Seismic names seven tools. They appear in this order:

```
search_content
get_content_answer
get_deal_answer
lookup_deal
get_content_recommendations
get_item_content
generate_pitch
```

One way to remember the list is to sort the names by the noun that each contains. Four names include the word "content": search_content, get_content_answer, get_content_recommendations and get_item_content. Two include the word "deal": get_deal_answer and lookup_deal. The remaining name, generate_pitch, is the only one that mentions a pitch.

Sorting by the opening verb gives a different grouping. Four tools begin with "get", namely get_content_answer, get_deal_answer, get_content_recommendations and get_item_content. The other three each have a verb of their own, which are "search", "lookup" and "generate". Two of the "get" names form a pair ending in "answer", one with "content" in the middle and one with "deal".

The same vocabulary runs through the plugin's description. Its tagline reads "Search, share content, and take action to win deals," and the listing says that users can search for content, get answers, see analytics and take action with personalized guidance. Words such as "search", "content", "answer" and "deal" thus occur both in that description and in the tool names.

The page that carries this list is claude.com/marketplace/plugins/highspot. It also identifies Highspot by Seismic as part of Seismic, which it calls "the Go-To-Market Performance company."